Right after a plumbing-quote assistant gained automatic backup-model retries, one older function began raising an error. A previous developer had written that function to set `fallbacks` on its request.

The new retries come from client-side fallback, beta SDK middleware for the Messages API that resends a refused request to the next listed model. A request that sets `fallbacks` conflicts with this middleware and raises an error. The fix is to send such requests from a client with no middleware, which in Python means keeping two clients:

```python
from anthropic import Anthropic, BetaRefusalFallbackMiddleware

retrying_client = Anthropic(
    middleware=[BetaRefusalFallbackMiddleware([{"model": "claude-opus-4-8"}])],
)
plain_client = Anthropic()
```

The older function switches to `plain_client`. Every call that leaves `fallbacks` unset can stay on `retrying_client` and use its beta Messages methods.